Last spring, the finance lead at a translation bureau capped what the subtitling team could spend in Claude Enterprise. A developer tidying up old teams now plans to erase that one, assuming the only effect is a shorter list.

That team is a Claude Enterprise group, and deleting it through the Admin API (`DELETE /v1/organizations/rbac_groups/{rbac_group_id}`, scope `write:rbac_groups`) changes two further things. Access changes, because the subtitlers lose the permissions of the roles attached to the group. Spending changes as well: if a group spend limit existed, it stops applying to them. Nobody is removed from the organization, so the subtitlers remain members after the cap is gone.

The developer should show the finance lead both effects before running the cleanup. If the group came from an identity provider (`source_type: "scim"`), the request returns 400 instead.